Claude Science, Anthropic's agentic research app, ships a library of pre-built Python skills. If enabled, these skills allow Claude to access certain major open scientific databases. A scientist asks a question in plain language, Claude writes and executes the query against the source of record, and the results come back with provenance. Information about network domains, connectors and skills can be found in the app's Settings.